**When a Managed Agents session is waiting on the client**

A session in the Claude Managed Agents beta (`managed-agents-2026-04-01`) can stop making progress while work still remains, because the next step belongs to the application. One case is a paused tool call that needs `allow` or `deny` through `user.tool_confirmation`. The other is a custom tool call whose output has to come back through `user.custom_tool_result`. A client reading the session's events recognizes this state by `requires_action` and should not treat it as completion.